# The bank's role in a declined Claude payment

A card payment for Claude involves the cardholder, Anthropic and the issuing bank, which is the bank that issued the card. When the payment is declined, these parties hold different information, and that difference determines whom to ask.

Anthropic does not receive detailed information from issuing banks regarding the specific reasons for a decline. A cardholder who wants to know why a transaction was refused should reach out to the issuing bank directly. The bank may be able to offer additional information that helps resolve the problem.

Two of the common causes of a decline concern details that the bank holds. The first is the billing address. The address associated with the payment method needs to match the address on file with the bank, and minor differences matter: leaving out an accent mark or misspelling the street name can be enough to trigger a decline. The second is the balance. The payment method needs sufficient funds to cover the total amount of the purchase, and Anthropic recommends that anyone who is unsure about their account balance contact the bank directly for assistance.

Anthropic's support team comes in after the troubleshooting steps have been tried. Those steps are confirming a supported billing location, verifying the billing address, completing 3D Secure (3DS) authentication if the transaction requires it, using an accepted payment method, confirming funds, retrying the payment, and contacting the bank. A cardholder who still encounters difficulties at that point should contact Anthropic's support team for further assistance.